A job board enriches 60,000 employer profiles by having Claude look up each company online. Worried about using up the organization's search allowance, an engineer starts splitting the work into tiny groups with sleeps and custom retry code.

That code isn't needed for search throttling on the Message Batches API, which processes Messages requests asynchronously and concurrently. The batch worker throttles the `web_search` server tool for each organization, so that highly concurrent batch processing does not exhaust the organization's web-search rate limit. When a request is throttled, the batch retries it automatically, and the developer handles nothing.

The trade-off is time. Most batches finish in less than 1 hour, but very large web-search batches might take longer to complete. The engineer should leave slack in the schedule and poll `processing_status` until it reads `ended`.